**I want a unit test asserting that thinking tokens always go up from one Claude effort level to the next. Good idea?**

That test could fail on perfectly normal responses. Effort sets how many tokens Claude spends on a response, but a higher level does not guarantee more thinking on each individual run. In Anthropic's three-run sweep on Claude Opus 5.5, one run at `high` used less thinking than any run at `medium`: thinking ranged over 19–116 tokens at `high` and 77–97 at `medium`.

Because runs vary, single calls are a poor basis for comparing levels. Gather many prompts, preferably real requests from your app, run them at each level and compare the averages. Treat it as a measurement across a set of prompts instead of a per-call assertion.